**`output_config.effort` in the Messages API**

`output_config.effort` is the request field that sets effort in the Claude Messages API. Effort is always on for models that support it; omitting the field means the model's default level is used. This Python SDK request runs Claude Opus 5.6 at `medium`:

```python
client = anthropic.Anthropic()

response = client.messages.create(
    model="claude-opus-5-6",
    max_tokens=4096,
    messages=[
        {
            "role": "user",
            "content": "Analyze the trade-offs between microservices and monolithic architectures",
        }
    ],
    output_config={"effort": "medium"},
)
```